**Acting as a service account means getting a token for it. Won't Claude Tag's "Block requests that mint new credentials" setting break that? And do I have to add the token exchange hosts to my allowed list?**

No on both counts. For a Google Cloud connection in Claude Tag, the token exchange happens inside Agent Proxy, the component that trades Claude's short-lived identity token for a Google credential. That includes the step of acting as the service account. Neither the **Block requests that mint new credentials** checkbox nor the allowed hosts affect the exchange.

You can leave the checkbox selected when you use a service account, and fill **Allowed Google hosts** with only the API hosts Claude needs for its work, such as `storage.googleapis.com`.